A developer is writing the architecture overview for a translation management app in which Claude updates localization string files. One part of the template asks where file edits execute and what data handling status the feature has.

The feature involved is the text editor tool on Claude Platform, used through the Messages API endpoint `/v1/messages`. It is a client-side tool, meaning it runs in the developer's environment. The app's own code carries out Claude's `view`, `str_replace`, `create` and `insert` commands on the files.

For data handling, `/v1/messages` with the text editor tool is eligible for zero data retention, with restrictions applying to Covered Models. It is also eligible for HIPAA readiness. An accurate overview records all of this: execution in the app's environment, zero data retention eligibility together with its Covered Models restriction, and HIPAA eligibility.